`mcp.max_result_bytes` (`CMA_MCP__MAX_RESULT_BYTES`) limits how many bytes of a single MCP tool result a session keeps on a self-hosted Claude Managed Agents server. Bytes past the limit are dropped by the server. The default is `8388608`, which is 8 MiB, and the smallest allowed value is `1024`. Raising it above the default doesn't admit larger responses, because the server refuses any response over 8 MiB.